**Autonomous Database auth options in the Oracle Spark connectors plugin for Claude Code?**

Three: wallet, IAM-DB-Token and API-key. According to its listing in the Claude plugin marketplace, the Oracle AI Data Platform Workbench Spark Connectors plugin has skills for connecting to the Oracle Autonomous Database family with those authentication methods. The family members it names are ALH, ADW and ATP, and the listing states the coverage compactly as "Oracle Autonomous DB family (ALH/ADW/ATP) via wallet/IAM-DB-Token/API-key". These skills are Spark connectors for use with Oracle AI Data Platform Workbench.